**`previous_message_id` when resuming on a thread**

`previous_message_id` sits inside the `thread` object of a continue request. To resume a Resumable Messages turn (Claude API beta) on a message thread, continue from the latest paused response. Send empty `messages` and the resumption token, and leave `system` and `tools` out. The request needs the `message-threads-2026-08-12` and `resumption-2026-10-08` beta headers.

```json
{
  "model": "claude-opus-5-6",
  "max_tokens": 32768,
  "messages": [],
  "thread": { "type": "continue", "previous_message_id": "msg_01XFDUDYJgAACzvnptvVoYEL" },
  "resumption": { "type": "enabled", "token": "Er0BCkYIBxgC..." }
}
```